**Q: I post the same metrics to our Slack channel by hand every morning. With Claude Tag, would I still have to ask for them each day?**

No. When a team checks the same numbers every morning, Claude Tag can post them on a schedule, and a single Slack message sets up the recurring report:

```text
@Claude every morning at 8, post yesterday's key metrics as a chart with a two-line summary of anything unusual.
```

Paste it in the channel where the metrics get discussed. The message gives the time, the data and the format, and stating the format keeps the daily post easy to scan. Metrics from a warehouse such as BigQuery or Snowflake need a data warehouse connection on the channel. You can list or cancel the scheduled report later.